**New to evals here. When trimming costs on a Claude app, can I look at the scores first and then decide how much quality loss is fine?**

That order is backwards. The quality-band gate, one of three adoption gates in an eval-driven cost-reduction search, requires you to state the band before running. You name how far a candidate's score may sit from the score of the incumbent, which is the configuration you have now. The candidate passes only if its held-out score lands inside that band. Held-out means scored on cases that were not used to pick the candidate. Write the band down before round 1, along with the other two gates, cost margin and mechanism. A change that stays inside the band still needs to pass both of those to be adopted.